**Briefing: Anthropic's Admin API in the ant CLI and SDKs**

On Aug 26, 2026, Anthropic announced that its Admin API, the interface for managing an organization, had become available in the ant CLI (a command-line tool) and in seven SDKs (software development kits). The release was labeled a beta, and the account type it applied to was API.

**Languages.** The seven SDKs are the ones for Python, TypeScript, C#, Go, Java, PHP, and Ruby.

**Where to find it.** In these SDKs, the Admin API sits under this namespace:

```
client.beta.organization
```

**What it replaces.** Anthropic presented the ant CLI and the SDKs as an alternative to two other ways of administering an organization. One is writing raw requests, and the other is working by hand in the Claude Console. A user can now manage the organization from the command line or from code in any of the seven languages.

**What it covers.** Nine areas of administration are reachable through the CLI and the SDKs:

1. Organization info
2. Members
3. Invites
4. Workspaces
5. API keys
6. Rate limits
7. Service accounts
8. Workload identity federation
9. Customer-managed encryption keys

An administrator whose tooling is written in Go, for example, can handle members, invites and workspaces from the Go SDK. A colleague who prefers a terminal can work on the same areas with the ant CLI.